**Following one family: the documents for Claude Haiku 3.5, 4.5 and 5.5**

Anthropic gives detailed documentation of its Claude models in documents called system cards or, for the oldest models, model cards. Tracing the Claude Haiku line through three versions shows that these documents differ in scope, in format and in address.

Claude Haiku 3.5 shares its document with a sibling. The Claude Haiku 3.5 and Sonnet 3.5 System Card covers both models, and it is a PDF file: https://www-cdn.anthropic.com/c7822cdc35ad788ec87e14b3a9d45010f1f86c38.pdf. A reader studying the 3.5 models has a second place to look, because the Claude 3 Model Card at https://www.anthropic.com/claude-3-model-card includes the latest 3.5 addendum.

With Claude Haiku 4.5 the sharing ends. Its system card, https://www.anthropic.com/claude-haiku-4-5-system-card, is one of three for version 4.5. The other two belong to Claude Opus 4.5 (https://www.anthropic.com/claude-opus-4-5-system-card) and Claude Sonnet 4.5 (https://www.anthropic.com/claude-sonnet-4-5-system-card), so comparing the three 4.5 models means opening three documents.

Claude Haiku 5.5 also has a card to itself, the Claude Haiku 5.5 System Card, found at https://www.anthropic.com/document/claude-haiku-5-5-system-card. The address has a `/document/` segment that the Haiku 4.5 address lacks, so it cannot be produced by changing "4-5" to "5-5" in the older link. Only three other system card addresses carry that segment: the ones for Claude Sonnet 5.5, for Claude Opus 5.6 and Sonnet 5.6, and for Claude Fable 5.2 and Mythos 5.2. The version number alone does not predict it, since the Claude Opus 5.5 System Card is at https://www.anthropic.com/claude-opus-5-5-system-card with no `/document/` in the path.